**Q: If I use `k12-lesson-differentiation` on my reading lesson, my below-level group gets an easier learning objective, right?**

No. In the ELA teacher plan produced by the `k12-lesson-differentiation` skill (from anthropics/k12-teacher-skills), the learning objective is the same for the below, at and above tiers, and it is preserved from the lesson you started with.

Student needs are recorded separately, in the Learner needs line of the plan's header. If you specified learner needs, they are described there. If you provided none, the line records that Universal Design for Learning (UDL) defaults were used, and it reads: "UDL defaults applied — sentence supports and vocabulary support across all tiers."